A doctoral student opens each Claude session by re-explaining her thesis topic, re-attaching the same papers, and repeating that she prefers short paragraphs.

The new Claude experience, which merges chat and Claude Cowork, has three features that carry this context. With memory, Claude uses what it remembers from her chats in the tasks it works on for her. Projects keep files, instructions, and context together for related work, and they work in every conversation, so the thesis papers belong in one. Instructions for Claude holds preferences that apply to every conversation, which suits the paragraph rule. She sets it in Settings > Your Claude, or in Settings > Account if she has the older Settings layout.

The experience is rolling out in stages on Pro, Max, and Ultra plans, and is available on Team and Enterprise where Chat and Cowork unified is turned on.